**Q: Once I add a `Read` deny rule, Claude Code can't see those files by any route, correct?**

That overstates it. `Read` deny rules in `permissions.deny` cover Claude's built-in file tools. In Bash, they can also cover file commands that Claude Code recognizes, such as `cat` and `head`, when a denied path appears as an argument, along with the target of a redirection like `< file`.

Searches are less complete. For the built-in Grep and Glob tools, Claude Code makes a best-effort attempt to leave denied paths out of the results. A Bash search is not filtered that way: running `grep -r` or `find` over a directory that contains denied files includes those files in the output.